Commercial performance for the period, along with a run's intake record and quote, has a fixed destination in the Claude for Manufacturing plugin: at quote release, Chain 1 feeds it to the Sales command-center page. The supplier signal and the sourcing package go elsewhere. They come out of Chain 5's sourcing half, and the page that carries them is the Supply Chain command-center page.